# A top-to-bottom tour of the tres-tx-story output

Given a transaction hash, the `tres-tx-story` skill in the TRES Finance plugin for Claude Code has Claude produce an HTML widget and then a short text. The parts come in this order.

1. **Header.** One line opens with the shortened hash in a monospace pill, then lists the chain, date, function name and a success mark.

2. **Diagram.** Two wallet circles flank a contract rectangle. A circle shows no more than three lines (name, address in monospace, role), and a wallet name exceeding 10 characters is truncated. The rectangle allows five lines: name, subname, function, address in monospace and type. They are centred at x=328 and must fit in 152px, about 21 characters at 9px, or be truncated. The dashed arrows move through the `flowDash` keyframe, which takes `stroke-dashoffset` to -40. Outflows and inflows use an 8 5 dash at 1.1s linear infinite, and gas uses 4 4 at 1.7s.

3. **Stat cards.** A three-column grid reports total sent in red, total received in green and gas paid in orange. Values stay under 12 characters, as in `264K LP`, and a sublabel breaks down the tokens when several assets are involved.

4. **Footer route card.** A yellow badge names the function, followed by "via ContractName", protocol tags and an "Explain X ↗" button. The button calls `sendPrompt('How does [ContractName/protocol] work?')`.

5. **Explanation.** Three to six plain sentences cover what happened, who took part, what moved in which direction, and the net result for the organization's wallets.

Cards and sections enter with staggered delays through the `fadeUp` animation (.5s ease forwards), starting from opacity 0 and `translateY(14px)`.